**I need a His tag on my miniprotein, and later maybe an Fc. Which end will the Binder Gauntlet skill tell me to use?**

Claude, following the Binder Gauntlet skill from anthropics/life-sciences, recommends whichever terminus meets two conditions: it is exposed to solvent, and it lies ≥ 15–20 Å from the interface with the target. The same rule applies to His or Strep tags, Fc, albumin-binding domains and PEG. It is possible that neither the N-terminus nor the C-terminus qualifies. In that case the skill has Claude state it plainly, because the result changes how the protein can be made and how its half-life can be extended.